When an AI drafts a division of jobs between people and an agent, the human can retain control in two ways. The AI is told to leave all judgment calls with a person and to list them, and it is told to finish by stating the team's goal, or north star, in one sentence for the human to correct. Both requests belong to Claude Academy's roster prompt in "Building Effective Human-Agent Teams."